**We've handled Claude's classifier refusals elsewhere and are adding a deployment on Microsoft Foundry hosted on Azure. How does its coverage compare with the Anthropic-hosted option?**

Coverage is narrower. Microsoft Foundry (hosted on Azure) has classifier refusals available in the Messages API on just five models: Claude Opus 5.5, Claude Opus 5, Claude Sonnet 5.6, Claude Sonnet 5.5 and Claude Haiku 5.5. These are the responses with `stop_reason` set to `refusal` that you get when a safety check declines a request.

Microsoft Foundry (hosted on Anthropic) lists 12 models. The seven missing from the Azure-hosted list are Claude Opus 5.6 and all the Claude Fable and Claude Mythos models: Claude Fable 5.2, Claude Fable 5.1, Claude Fable 5, Claude Mythos 5.2, Claude Mythos 5.1 and Claude Mythos 5.